**I'm using web search together with a JSON schema, and the response has more than one text block. Two of them even look like JSON. Which is the real answer?**

Take the last `text` block. When a Claude API request combines JSON outputs (a schema sent in `output_config.format`) with server tools such as web search, the final `text` block is the place to read your JSON.

Earlier blocks can hold content that Claude wrote around a tool call. That content may be ordinary text, but it can also be JSON, so picking the first block that parses successfully isn't a reliable way to find the result. Go through the response's content, keep the blocks whose type is `text`, and parse the final one. With web search, the JSON carries no citations.